Who signed it, whom it is for, and which account it represents: a Google Cloud identity token should answer these correctly prior to being exchanged under Workload Identity Federation for Claude API access. The expected issuer is `https://accounts.google.com`, the expected audience is `https://api.anthropic.com`, and the expected account is whichever address the federation rule lists. Decode the token and find those values in its `iss`, `aud` and `email` claims, respectively.